**The deny decision for a custom tool**

Deny is the decision under which the client does not run a custom tool. It comes from the server's per-call evaluation of `tools.custom.permission_policy` in `anthropic_beta_bedrock_agent`, the Anthropic Terraform provider's resource for a Managed Agents agent on Amazon Bedrock. The server closes the call with an error result itself. Any result the client sends for that id has no effect, and the agent continues.